**The Zoom plugin's view of the Zoom Video SDK for Linux**

The Zoom plugin for Claude, kept in the `partner-built` folder of Anthropic's knowledge-work-plugins repository on GitHub, includes a video-sdk skill. That skill describes the Zoom Video SDK for Linux as following a hierarchical singleton pattern: one SDK object sits at the top, and the session, users and feature helpers are reached through it. According to the skill, understanding this hierarchy "is the key to navigating the entire SDK."